# Worked Example: From Raw Data to Differential Expression with scVI

The scvi-tools skill of the Bio-Research plugin, in Anthropic's repository anthropics/knowledge-work-plugins, offers an example workflow that chains five command-line scripts for single-cell analysis. It starts from a file named `raw.h5ad` and ends with a table of differential expression (DE) results.

**Step 1: validate.** The input is checked for compatibility before anything else happens.

```bash
python scripts/validate_adata.py raw.h5ad --batch-key batch --suggest
```

**Step 2: prepare.** Quality control (QC) and selection of highly variable genes (HVGs) produce `prepared.h5ad`. The example sets the number of HVGs to 2000.

```bash
python scripts/prepare_data.py raw.h5ad prepared.h5ad --batch-key batch --n-hvgs 2000
```

**Step 3: train.** The prepared file is used to train an scVI model, with `results/` as the output directory. The same `--batch-key batch` option appears in all of the first three commands.

```bash
python scripts/train_model.py prepared.h5ad results/ --model scvi --batch-key batch
```

**Step 4: cluster and visualize.** The clustering script, which covers neighbors, UMAP and Leiden clustering, reads the trained data at a resolution of 0.8.

```bash
python scripts/cluster_embed.py results/adata_trained.h5ad results/ --resolution 0.8
```

**Step 5: test for differential expression.** This command takes the model, the clustered data and an output CSV path, and it groups cells by Leiden cluster.

```bash
python scripts/differential_expression.py results/model results/adata_clustered.h5ad results/de.csv --groupby leiden
```

The order is therefore validation, preparation, training, clustering and DE analysis. The scripts are modular and can be chained together or modified as needed.